Silence in your inbox can be expected behavior for risk detection on a self-hosted Claude Managed Agents server. Ask three questions. Did the check fail or hit the spend limit? Then nothing was sent. Did a server restart fail the daily check? Then the message is held until the following daily check. Did you dismiss the session? Then you hear about it only when a later review flags it once more.